Between obtaining a token and joining a session, an Android app on the Zoom Video SDK has two jobs: it initializes the SDK and it registers its core listeners. In this ordering, both are done before the join takes place. They make up step two of the operational sequence in the Android Lifecycle Workflow, the page that the Zoom plugin for Claude includes in its Video SDK skill within Anthropic's knowledge-work-plugins repository.